**Q: I'm using the law-student plugin from Anthropic's claude-for-legal GitHub repository. If a flashcard has no warning tag on it, I can treat the rule as settled and skip checking it, right?**

No. The plugin's content-generating skills flag their confidence with inline markers, which are bracketed notes such as `[VERIFY: claim — check source]` or `[UNCERTAIN: specific reason]`. A rule statement or flashcard without a marker is one the skill is confident in, but that confidence does not replace your own source-checking. The plugin's README puts it this way: "Trust the flags more than the absence of flags." Take a flag seriously when one appears, and check unflagged rules against your sources anyway before an exam.